A rise from 7.29 to 8.08 out of 10 was recorded on Fundamental Research Labs' spreadsheet benchmark after a model swap that involved no prompt changes. The product being measured was Shortcut, the lab's AI-powered spreadsheet tool, and the model it moved to was Claude Opus 4.6, which Anthropic released in February. Anthropic's customer case study reports both scores.